**Do I have to pick between live output and the full message object? I assumed streaming from Claude meant giving up `usage`.**

You can have both from one request. In the Claude TypeScript SDK, iterate the stream from `client.messages.stream({...})` with `for await`, then call `await stream.finalMessage()` on the same object. It returns the complete message, and `usage.output_tokens` on it is the output token count.

```typescript
const stream = client.messages.stream({
  model: "claude-opus-5-6",
  max_tokens: 64000,
  messages: [{ role: "user", content: "Summarize the rules of chess" }],
});

for await (const event of stream) {
  if (event.type === "content_block_delta" && event.delta.type === "text_delta") {
    process.stdout.write(event.delta.text);
  }
}

const finalMessage = await stream.finalMessage();
console.log(`Tokens used: ${finalMessage.usage.output_tokens}`);
```

There is no need to wrap `.on()` events in `new Promise()`, because `finalMessage()` handles completion, error and abort states internally.